# Test plan: boundary cases for image-heavy Claude agents

These tests target an agent that calls Claude in a loop, resends its history each turn, and uses the computer use toolset. The "many-image rule" below means the tighter per-image dimension limit that replaces 8000x8000 px once a request contains more than 20 images.

**T1. Exactly 20 images, some 6000 px wide, in ordinary user turns.** Expected: the many-image rule does not apply.

**T2. Add a 21st image.** Expected: the rule now covers all 21, old and new alike. Any image over the limit yields an `invalid_request_error` mentioning "many-image requests". Log the message, since it states the current limit in pixels.

**T3. Slow accumulation.** Run many turns, adding one screenshot per turn inside `tool_result` content. Expected: the threshold is crossed even though each turn is small, because resent images and nested tool screenshots are all counted.

**T4. PDFs in the history.** Send 19 images and two PDF document blocks on Amazon Bedrock, then on Claude Models on Google Cloud (Google managed). Expected: both platforms count the documents, so the request is over the threshold.

**T5. Mitigations.** Repeat T2 to T4 with every image at most 3,000 px in width and height, then again with history trimmed to 20 image and document blocks. Expected: either approach clears the many-image rule on all platforms.

**T6. One oversized screenshot.** Return a single `tool_result` screenshot larger than the model's long-edge or visual-token limit (a visual token is a 28×28-pixel patch). Expected: a validation error, with no downscaling by the API. The same holds for zoom images and for the browser use toolset. Passing T5 does not cover this case, so the application resizes such images to the model's limits before returning them.